Prompt caching for Claude pays off in lower latency and cost only while the start of your prompt is byte-for-byte identical to a recent request. Three ordinary changes break that match silently: putting a tool in a different position, interpolating a timestamp into the system prompt, and editing a message from earlier in the conversation. Any one of them can invalidate the cache. On the Claude API, the visible symptom is `usage.cache_read_input_tokens` falling to zero, and cache diagnostics is the feature that reports where the requests diverged.